**Security review flagged our Claude bash filter. It already blocks `rm`, `sudo` and `curl`, so what's wrong?**

*We thought denying the dangerous binaries was the standard approach.*

The reviewer is right: for the Claude API bash tool, a blocklist is not sufficient. Commands come from the model and count as untrusted output, so the filter has to work the other way round. Keep an allowlist, a set of executables that are permitted, and refuse everything that isn't on it.

The handler must also reject these shell operators wherever they appear: `&&`, `|`, `;`, `` ` `` and `$()`. When it refuses a command, send back a `tool_result` with the reason in `content` and `"is_error": true`. Filtering goes alongside an isolated environment (container, VM or restricted user), timeouts, resource limits and a log of every command.